The `stderr` field of a `code_execution_result` is where a timed-out programmatic tool call is reported. In this Claude API feature (code execution version `code_execution_20260120` or later), Claude's code calls your tools, and a result that arrives too late produces output like this:

```json
{
  "type": "code_execution_result",
  "stdout": "",
  "stderr": "TimeoutError: Calling tool ['query_database'] timed out (no response after 270s).",
  "return_code": 0,
  "content": []
}
```

In this example `stdout` is empty and `return_code` is 0. On a supported model such as `claude-opus-5-6`, Claude receives the error and typically retries the call.